**I turned on `require_loaded_settings: true` in our Claude apps gateway and assumed it covered everyone who signs in. Doesn't it?**

No. The option, which returns `403` for model requests lacking the header Claude Code sends after loading managed settings, checks only developers who match a policy with Claude Code settings. Anyone outside those policies goes unchecked.

You can add a policy to bring more developers under the check, but take care with what it contains. Once the gateway delivers settings, Claude Code by default ignores most keys in a device's MDM policy or `managed-settings.json`. Copy the deny rules, hooks, and any other settings you need from those sources into the new gateway policy.